**Q: Building a coding assistant on the Claude API. Must I write the file-editing and shell handlers from a blank page?**

You have a starting point for both. Anthropic provides a reference implementation for the text editor tool and another for the bash tool.

The text editor tool is the one to use when Claude has to read or modify files. Through it, Claude can view, create and edit files. It is a client-side tool, which means that the operations go through your implementation rather than running on Anthropic's infrastructure. The bash tool is client-side too: Claude emits the shell commands, and your harness executes them.